**Results that shift while you page through a report**

Results can change between one page of a Usage and Cost Analytics API report and the next. Say your project rows still miss the total even though both responses show the same refresh time. Unread pages are the next thing to rule out, and after that you repeat both requests. No field value will warn you here through the refresh time, because each page repeats the `data_refreshed_at` of page one. This applies to the beta reports by project and project tag, which use the header `analytics-usage-cost-2026-08-24`.